Nothing on the program card refers to the farm cooperatives that an agricultural-advisory app serves, yet the whole point of enrolling is to cover them. The app's admin could accept now and look for a setting afterwards.

Accepting first is the wrong order. To offer Enterprise Frontier Safeguards (EFS) to customers on Claude Platform, the **Enterprise Frontier Safeguards** card under **Programs** in the Verification Portal (portal.anthropic.com) should mention customers. When it doesn't, the admin chooses **Customer use** when the portal asks, and does so before accepting the terms.

The choice deserves a deliberate decision, because a company can't switch back from **Customer use** by itself. There is also a case where the admin should go no further: if the portal doesn't offer the **Customer use** choice, the company stops and asks its Anthropic account team.